**Q: The skills report gives me org-wide numbers, which is nice, but I'd love to see who uses what. Can it split by person or team?**

It can, through `group_by[]` on `GET /v1/organizations/analytics/skills`, the Claude API's beta Get Skill Usage endpoint for Claude Enterprise organizations (API key with `read:analytics`). Use `user_id` to break usage out per member, `rbac_group_id` per RBAC group, or `product` per product surface.

```
GET /v1/organizations/analytics/skills?date=2026-03-02&group_by[]=user_id
```

Each grouped row carries the requested dimension values as additional fields, and grouped results paginate through `next_page` just as ungrouped ones do. The parameter takes at most 100 entries, and an unsupported dimension returns 400. Note that `rbac_group_id` rows can overlap and sum above org-level totals.